In a houseplant-care app, the Java backend pulls Claude's replies apart with a hand-written JSON parser that breaks whenever someone mistypes a key. Its new maintainer wants ordinary Java objects going out and coming back.

The Anthropic Java SDK works that way throughout. To call the Claude API, build an instance of a `Params` class and pass it to the client method that corresponds to it. When the response arrives, the SDK deserializes it into an instance of a Java class. For Messages, the method is `client.messages().create(...)`, its input is a `MessageCreateParams`, and its result is a `Message`:

```java
import com.anthropic.client.AnthropicClient;
import com.anthropic.client.okhttp.AnthropicOkHttpClient;
import com.anthropic.models.messages.Message;
import com.anthropic.models.messages.MessageCreateParams;
import com.anthropic.models.messages.Model;

AnthropicClient client = AnthropicOkHttpClient.builder().fromEnv().build();

MessageCreateParams params = MessageCreateParams.builder()
    .maxTokens(1024L)
    .addUserMessage("Hello, Claude")
    .model(Model.CLAUDE_OPUS_5_6)
    .build();

Message message = client.messages().create(params);
```

The maintainer can retire the parser and work with `message` directly.